Wedding planners pay a monthly fee for a seating-chart and vendor-email tool whose assistant runs on Claude in Microsoft Foundry. The vendor's developer wants Anthropic's programs to apply there and has already booked an hour with the Azure admin to prove ownership of the subscription.

That meeting can be cancelled. The do-it-yourself route is a linked cloud account, where an organization enters an account ID in the Verification Portal and an admin runs a setup. This product is an exception to it, because the vendor's own customers use Claude through the product on Claude in Microsoft Foundry. In that case the vendor doesn't link the Azure subscription. The Anthropic account team links the vendor's Foundry organization.

The developer's task is to contact the account team with the right details. "If you use Microsoft Foundry", part of the guide "Use user profiles on a cloud platform", describes what to send.